**curl for fetching a service account: the variable says API key, so an API key goes there?**

*I have a curl snippet for the Claude API's Get Service Account endpoint that uses `$ANTHROPIC_API_KEY`. Do I just export my Admin API key?*

Don't go by the variable's name. The command is:

```bash
curl https://api.anthropic.com/v1/organizations/service_accounts/$SERVICE_ACCOUNT_ID \
    -H 'anthropic-version: 2026-10-21' \
    -H "Authorization: Bearer $ANTHROPIC_API_KEY"
```

The bearer value has to be an OAuth access token with the `org:admin` scope, because this endpoint does not accept Admin API keys. Get the token from `ant auth login --scope org:admin` or from a workload identity federation rule, and store it in `ANTHROPIC_API_KEY`. Set `SERVICE_ACCOUNT_ID` to the `svac_...` ID of the service account you want to retrieve.